**`ant` CLI and `@` values in customer key details**

The `ant` CLI reads a value such as `@.env` as the name of a file and sends what that file contains. This matters when a platform registers a customer's encryption key for Enterprise Frontier Safeguards (EFS) on Claude Platform through the Admin API, because the key values come from the customer. Check each one first and accept only letters, digits, `:`, `/`, `.`, `-` and `_`. The `@` character is outside that list, so a value like `@.env` is rejected.